`realpath` is the function that the mcp-builder skill's guide to the Model Context Protocol (MCP) TypeScript SDK v2, in the anthropics/skills repository, names for handling resource template variables that become filesystem paths. A template variable is a value matched from a resource URI pattern. The guide says to resolve such a value with `realpath` and to reject anything outside the server's root directory, with both steps done before the file is read.